A developer adding Claude API access to a project needs the right package name, and that name differs by language. In a TypeScript project it is the scoped package in `npm install @anthropic-ai/sdk`. Go code pulls a module path ending in `/v2`: `go get github.com/anthropics/anthropic-sdk-go/v2`. The C# package is capitalized, as in `dotnet add package Anthropic`. Ruby and Python both use the lowercase name, through `bundle add anthropic` and `pip install anthropic` respectively. Each command installs the Anthropic SDK for its language.